A crossword app has twenty years of archived puzzles and wants a gentle hint written for every clue. Nobody is waiting on a screen for these hints, since they ship with next month's update, yet the developer's loop sends one call after another to Claude at full price.

The Message Batches API on Claude Platform suits work like this. It gives up the immediate reply in exchange for a lower bill: Messages API requests submitted to `POST /v1/messages/batches` are processed asynchronously and cost 50% of standard prices. The reduction covers all token usage.

The wait is bounded. Most batches complete within 1 hour, and the maximum is 24 hours, so the developer should plan around the full day and treat the one-hour finish as the usual case. In TypeScript, the hints are submitted with `client.messages.batches.create({ requests })` from `@anthropic-ai/sdk`.